# Async tools on the Messages API: what Claude does while a call runs

Async tools let an application answer a slow custom tool call immediately and deliver the outcome later. They are a Claude API Messages API feature that needs no beta header of its own and works on Claude Opus 4.8 and newer models, such as `claude-opus-5-6`. The application makes a call async through the call's first result: a `tool_result` block whose `status` is `"running"`, called a running result. Any other tool calls from the same response are answered in that same message, as usual. A further `tool_result` block sent afterward for the same call is a late result.

While the work is in progress, `claude-opus-5-6` may reach a point where it has nothing left to do or say. The wait tool (type `wait_20261101`, name `wait`) exists for that moment. Lacking it, the model would have two poor options: poll the work over and over, or finish its turn with nothing to tell the user.

Waiting is optional. If the model has a report to give or a user question to answer, it can write that text and end its turn while the call is still running. The work goes on, and the application sends the result in a new `user` message once it is ready.

Declaring the wait tool brings two obligations. First, a request must list it in `tools` whenever `messages` holds a running result or a late result, and this remains true after all the async calls have finished. Second, once the tool is listed, the model may call `wait` in any response, including one where nothing is running. The application must answer those calls, since the waiting takes place on the application's side.